**Q: A colleague told me Zoom's admin workspace read scope isn't a full superset of the regular one, because the floor map call is missing from it. Is that right?**

Your colleague is right, going by the classic OAuth scopes reference in the partner-built Zoom plugin for Claude (anthropics/knowledge-work-plugins repository). There, Get a workspace location floor map is listed under `workspace:read` but not under `workspace:read:admin`.

It is the only such gap. The other six `workspace:read` APIs appear under both scopes: List workspaces, Get a workspace's reservations, Get a workspace reservation by reservationId, Get a desk assignment, Get a location's hot desk usage, and List workspace additional information with time range.